**What `"tags": {}` means on a Compliance API remote session**

An empty `tags` object on a remote session in the Claude Compliance API (Claude Enterprise only) is what a session with no user-set tags returns. The same `{}` can appear for other reasons, including these:

* The session belongs to a project.
* A customer-managed encryption key protects the stored session.
* The organization that holds the session isn't eligible for tags.

These cases are examples rather than a complete list, so `{}` alone does not identify the cause.